**When adding a provider is justified after a failed resume**

Whether a new session also fails decides if an administrator should touch the provider list on an SSH host used by Claude Desktop. The case is a resume that stops with `Resumed sessions need Amazon Bedrock's own address, which isn't set on the host.` While new sessions work, the list stays as it is. When they fail as well, the provider in use is added, limited to `bedrock` and `mantle`. The list in question is `allowedProviders` in the host's managed settings.